Yusuf administers Claude in Slack for an insurance brokerage on the Enterprise plan. He edits channel settings daily, but now the claims team lead wants to look after her own channel, and Yusuf is unsure whether his role lets him appoint her.

Yusuf is a Claude Tag admin: his custom role includes the **Claude Tag Admin** permission. What the team lead is asking to become is a channel manager, a member named to set up specific channels without the Owner role.

Appointing her depends on a second setting. A Claude Tag admin can add and remove channel managers when the role also sets **Identity & Access** to **Can manage**. Yusuf should check his custom role for that value. Once the role carries both, he can add the claims lead as a channel manager and remove her later.